Delete project in the Compliance API (Claude Enterprise, projects in the new projects experience) has three ordered retry rules for a call that doesn't return 200. Use the first row that matches.

| Result | Action |
| --- | --- |
| `x-should-retry: false` header | Don't repeat the call. |
| Timeout or 5xx response | Repeat with backoff. |
| 429 | Wait at least `retry-after` seconds, then repeat. Back off if the 429 repeats. |